**Briefing: the speed-to-lead digest for scheduled runs**

When the speed-to-lead skill in Anthropic's Small Business plugin runs on a schedule, it reports to the business owner in a digest with a fixed layout:

```
## Inbound — <period>

<count> inquiries · median time to draft <time> · oldest draft waiting <time>

🔥 <n> need you now
   - <name, company> — <one line> → <action> (paged <channel> at <time>)

✎ <n> drafted, waiting for your approval
   - <name> — <what they wanted> · draft proposes <meeting time>
   - <name> — unclear, draft asks <the question>
   - <name> — out of scope, draft refers to <referred to>
   Say "send the qualified ones" or "send all" to approve this batch.

⚑ <n> held, no draft
   - <name> — <what the message asked for> → verify by <channel on file>

✓ <n> approved and sent since the last digest
   - <name> — <what they wanted> · <meeting time, if booked>

<Anything unavailable this run.>
```

**The top line.** It carries the inquiry count and two times. The median time to draft is what the skill treats as proof that it works overnight. The oldest draft's waiting time nudges the owner to approve the batch and keeps the response time honest.

**The order.** Four sections follow: leads that need the owner now, drafts awaiting approval, held messages with no draft, and replies approved and sent since the last digest. Anything unavailable that run comes last. Hot leads always go first, even if no other section has entries. The skill's reason is that the owner reads the first section and acts on it, so a digest that buries hot leads in a chronological list of everything that happened has failed at its only job.

**Approval.** The owner releases a batch by saying "send the qualified ones" or "send all." Until the owner has approved it, nothing in the digest is described as answered or booked.